**I've always figured the shortest compaction summary is the best one, shrinking everything evenly. Should I prompt Claude Fable 5.1 that way?**

Anthropic's client-side compaction instruction for Claude Fable 5.1 takes a different approach. Its goal is a summary from which a new context window can continue without redoing work or being given the constraints again. Six items must be complete even if the summary grows: problems and their handling, options considered, requests and decisions and constraints, current status, open items, and hard-to-reconstruct details. Everything else stays concise.

Compression is also deliberately uneven between the two voices. What the user said, requested, shared, or established stays close to their own words. The model's explanations and reasoning can shrink much further, down to what they concluded or produced, provided nothing from the six items is lost.